**Troubleshooting false positives in model-driven vulnerability scans**

These notes draw on Anthropic's guide to securing source code with Claude Opus, "Using LLMs to secure source code" (May 2026).

*Symptom: findings depend on inputs that your environment trusts.* Anthropic names a poor understanding of trust boundaries as the most common cause of false positives. The model might assume a client could send corrupted values, or that an attacker could control the config, when those inputs are trusted. The remedy is to name what is trusted: if you trust config files or authenticated clients, write that into the threat model, the document that defines what counts as a vulnerability.

*Symptom: real vulnerabilities go unreported.* The reverse error occurs when the model takes an internet-facing service to be internal-only. In both cases the model is wrong about the threat model, not the code.

*Symptom: code owners reject proven bugs.* One team scanning a large project saw a 40% false positive rate although findings were reproducible and PoCs (proofs of concept) showed exploitability. The owning dev team dismissed the bugs because they fell outside the project's threat model. Another team's CISO said the model has "good context of the code, but not good context of us."

*Further practices.* Consider dependencies' published policies directly instead of rebuilding a policy from scratch; vLLM's `security.md`, SQLite's "Defense Against the Dark Arts" and ImageMagick's security policy are examples. Keep `THREAT_MODEL.md` current in the repo so the discovery agent reads it before searching and skips known non-issues.

*Where the threat model takes effect.* In discovery it sets scope by partitioning code, prioritizing targets and skipping out-of-scope areas, which helps with codebases too large to scan whole. In triage it filters, calibrating severity to your system and environment.